Before leaving for a new job, Aaliyah is tidying the Zoom code she wrote for an events firm. The next maintainer will need to know which permission each function depends on, and at present that knowledge exists only in her head.

The Zoom plugin's OAuth scopes-architecture guide, from the partner-built plugin in Anthropic's knowledge-work-plugins repository, recommends documenting each function's required scope (its Zoom OAuth permission) in a code comment. Its example is a function that creates a meeting for a user:

```javascript
/**
 * Create a meeting for a user
 * Required scope: meeting:write:admin (Classic) or meeting:write:meeting:admin (Granular)
 */
async function createMeeting(userId, meetingData) {
  // ...
}
```

The comment names both scope types: the broad Classic `meeting:write:admin` and the narrower Granular `meeting:write:meeting:admin`. Aaliyah can add a matching "Required scope" line above each of her own functions that calls Zoom.